`onAuthenticationReturn` and `onLoginReturnWithReason` are two callbacks of the Zoom Meeting SDK's IAuthServiceEvent interface. The first delivers the authentication result from JWT token validation. The second delivers a login result with a fail reason, and it applies to user login, not JWT.

```cpp
void onAuthenticationReturn(AuthResult ret) override;
void onLoginReturnWithReason(LOGINSTATUS ret, IAccountInfo* pAccountInfo, LoginFailReason reason) override;
```

The Zoom plugin's Windows guide states that with JWT auth only `onAuthenticationReturn` fires and that the interface's other methods are for user login.